**Do I have to write a cursor loop to export every member of our Anthropic org?**

*I did this with curl once and had to request each page myself. Now I'm in Python and need each person's ID, email and role for a spreadsheet.*

You can skip the loop. With curl, the Admin API returns one page per request, but the Python SDK gives you an iterator that fetches further pages as you go:

```python
for user in client.beta.organization.users.list(limit=10):
    print(f"{user.id}: {user.email} ({user.role})")
```

Here `limit=10` sets how many members arrive per page. It does not cap the total, so an organization with 45 members prints 45 lines. The `client.beta.organization` accessor is available in SDK releases from August 26, 2026 on.